Searching a session's events for an interrupt that was sent during a budget pause turns up nothing, and the active outcome (a rubric-graded loop begun by `user.define_outcome`) shows no sign of it either. Claude Managed Agents (beta) accepts a `user.interrupt` at the budget cap, ignores it and does not persist it. Had the session not been paused at its budget, the same event would have recorded the cancellation in the outcome as `span.outcome_evaluation_end.result: "interrupted"`.